Every Monday, the developer of a real-estate listing assistant tweaks its prompt by hand, reruns her 80 scored examples, and jots the result in a notebook. The assistant calls Claude through the Claude API, and she wants a more systematic way to make it better.

The `/claude-api hillclimb` command fits. It is the entry point to the hill-climbing workflow, which improves a Claude-powered app iteratively against a fixed eval. An eval is a set of test cases with a way to score the app's answers, and her 80 examples already are one. She starts the workflow with:

```
/claude-api hillclimb
```

The agent running the workflow takes its steps in order. It completes the prerequisite steps, puts questions to her with a recommended default for each, and needs her sign-off on the plan before the loop of improvement rounds begins.